A report from `/claude-api cost-optimize`, the Claude API cost-optimization workflow, has six parts in this required order:

1. Scope, quality bar, baseline, platform and pages fetched, with dates
2. Token profile
3. Ranked shortlist
4. Proposed changes
5. Levers skipped
6. Next step or approvals needed

The shortlist table also has required columns: `Lever`, `Type`, `Savings ceiling` and `Data source`. Everything else about the format stays flexible.